`tools fetch failed` is a status that the `/mcp` panel in Claude Code showed, before v2.1.302, for certain MCP (Model Context Protocol) servers. It appeared for a server that used protocol revision 2026-07-28 and left `resultType`, `ttlMs`, or `cacheScope` out of its replies. If your Claude Code version is older than v2.1.302 and a server displays this status, update Claude Code.